**How sessions turn into queued work**

Creating a session in a Claude API self-hosted environment causes something to be queued, and so does sending new messages to a session that has been dormant for a long time. What sits in the queue is found by polling: the environment worker polls for something to execute in a self-hosted sandbox. Each queued unit is called a work item, and the beta API models it as a `BetaSelfHostedWork` resource.